**When the launcher is missing on an SSH host**

For credential kinds that sign in on the host, a missing launcher leads to a refused SSH remote session in Claude Desktop on third-party (3P) before 20.12914.0, unless an Amazon Bedrock named profile is in use. In 20.12914.0 or later, a new session goes ahead with the user's own sign-in on that host. Organizations that depend on a launcher to start Claude Code should run two checks ahead of the update. First, every host on `sshHostAllowlist` names the launcher or comes off the list. Second, every device, plus any bootstrap server's response, sets `claudeCodeProcessWrapperEnabled` to `true`, since devices lacking it bypass the launcher.